**Switching direction without storing messages twice**

*Question:* Newest-first read of a local session died with `transcript_page_read_limit_exceeded`. Several pages already saved. Back off and retry, or start over and risk duplicates?

*Answer:* Start over in the opposite direction, and don't retry. When a Claude Compliance API request with `order=desc` gets this 400 error code, begin a new walk (one pass through the session's pages) oldest first. Send no `page`, and either omit `order` or set `order=asc`:

```text
GET /v1/compliance/apps/sessions/local/{session_id}/messages?order=asc
```

Pass each response's `next_page` value as `page` until it is `null`, with a client timeout of at least 5 minutes. Duplicates are easy to handle: messages you stored from the newest-first read keep the same `id`, so deduplicate on `id`.